**A teammate told me that anything in beta on Claude Platform gets neither zero data retention nor HIPAA eligibility. Does that describe context editing?**

For context editing, your teammate is half right. The feature, which clears old tool results or thinking blocks from a conversation on the API side, is in beta and needs the header `context-management-2025-06-27`. It is nonetheless eligible for zero data retention (ZDR), with one caveat: restrictions apply to Covered Models.

The HIPAA half of the claim is correct, since context editing is not eligible for HIPAA. Treat the two statuses as separate answers: ZDR is eligible with Covered Model restrictions, and HIPAA is not eligible. Both apply to `/v1/messages` requests that include `context_management`.